**Do I need to write my own rejection text, or restart the loop, after `confirm` returns false?**

You don't need to do either. In the beta computer toolset for the Python and TypeScript SDKs, `confirm` is the callable that approves or refuses each tool call. A call it refuses receives an error result, and the run carries on from there. Claude is told about the refusal through that result. When the refused call is `type`, the text it reads is:

```text
The user did not grant permission to run 'type'. Do not retry it unless the user asks you to.
```

Your callable's part is only to return the boolean: `False` in Python or `false` in TypeScript.